**Exit status 1 from mod tests in CI**

A CI job that tests a Claude Code mod can rely on the exit code. Status 1 has two documented causes. One is a failed test, which you can identify in the output because every test is listed by name with its pass or fail result. The other is that your own mods can't load in the job's shell; look for a line that gives the reason and starts with `claude plugin test: hooks modules are turned off`. The command that behaves this way is `claude plugin test`.